An orchestra's program-notes editor has caught up on past events after a reconnect and now needs a loop for new ones. That loop must avoid repeats, cope with items that lack an identifier, and stop at the right time.

The live pass of a Claude Managed Agents reconnect does all three. In TypeScript, `seenEventIds` is the set filled from `events.list()` and `handle` is the editor's own function:

```ts
for await (const event of stream) {
  if (!('id' in event)) continue
  if (!seenEventIds.has(event.id)) {
    seenEventIds.add(event.id)
    handle(event)
  }
  if (event.type === 'session.status_terminated') break
  if (event.type === 'session.status_idle' && event.stop_reason.type !== 'requires_action') break
}
```

The first line exists because live previews have no ID and so cannot be deduped. The two break checks sit outside the seen-ID block and run for already-seen events as well. If the stream throws or ends before either break, the whole reconnect runs again.